Developers at a game studio often send Claude Code a message, playtest a level for several minutes, and return to find the next reply slower and more expensive. Their IT lead, Marisol, wonders whether the reuse of earlier context is at fault and considers shutting it off for everyone.

The symptom fits an expired prompt cache. Claude Code's prompt cache, which lets the API reuse already processed context, has a five-minute or one-hour lifetime, and after it expires the next response can be slower and costlier while the cache rebuilds. Disabling caching would make every turn reprocess the full history.

What Marisol wants is control over the lifetime, called the TTL. An organization sets how long the main conversation's cache lasts by adding `CLAUDE_CODE_PROMPT_CACHE_TTL` to the `env` block of managed settings. This variable concerns the main conversation; subagents fall outside the main-conversation TTL bucket.